**`actor_ids[]` and `user_ids[]`**

`actor_ids[]` and `user_ids[]` are Claude Compliance API filters that take the same `user_...` identifiers, the ones List organization users returns in each record's `id`. The Activity Feed uses `actor_ids[]`. Chats and messages retrieval and the remote session list use `user_ids[]`. Neither filter exists on the local session list, so a local session is attributed through the `user.id` on its session object.